**Inherited code on TypeScript Agent SDK 0.2.x using V2 sessions. How many methods do I need to learn to read it?**

Three steps cover the whole surface of the V2 session API:

1. Open the conversation. `createSession()` starts a new one and `resumeSession()` continues an existing one. In the code's imports they appear as `unstable_v2_createSession` and `unstable_v2_resumeSession`.
2. Pass a message to Claude with `session.send()`.
3. Read the response with `session.stream()`.

Steps two and three repeat for each turn of the conversation. Keep in mind that this experimental API was removed in TypeScript Agent SDK 0.3.142 and is no longer supported. The inherited code runs on 0.2.x or earlier, and upgrading means migrating it to the `query()` API.